**I think I can put the raw key straight into the Authorization header for my plugin's MCP server, with nothing in front of it. And how do I tell whether the token is even loaded?**

A bare token is the wrong format. The plugin-dev toolkit's MCP authentication reference for Claude Code plugins shows that the value needs the `Bearer ` prefix:

```json
// Correct
"Authorization": "Bearer sk-abc123"

// Wrong
"Authorization": "sk-abc123"
```

For a "token not found" problem, print the environment variable, and set it if the output is empty:

```bash
# Check environment variable is set
echo $API_TOKEN

# If empty, set it
export API_TOKEN="your-token"
```

The literal token above only illustrates the format; real configurations should use `"Bearer ${API_TOKEN}"`.